**My app embeds the TypeScript Agent SDK and supplies its own policy via `managedSettings` in `Options`. Can I preview the merged result, and can I trust it to match the live run?**

You can preview it with `resolveSettings()`, the alpha function that resolves effective Claude Code settings without spawning the CLI. Its `options.managedSettings` field takes a `Settings` value with the policy-tier settings that the embedding host provides, and it defaults to `undefined`. The field follows the same rules as `managedSettings` in `Options`.

```typescript
import { resolveSettings } from "@anthropic-ai/claude-agent-sdk";

// hostPolicy is your app's Settings object
async function previewPolicy(hostPolicy) {
  return resolveSettings({ managedSettings: hostPolicy });
}
```

An exact match isn't guaranteed. `resolveSettings()` doesn't execute a configured `policyHelper`, the admin's subprocess, so the snapshot can contain settings that a live session drops.